Records of a HubSpot custom object are created, read, updated and deleted through the v3 object paths, but only after the object has been defined. The path takes either its `objectTypeId` (`2-<n>`) or its `fullyQualifiedName` (`p_<name>`). Both identifiers appear in the object's definition, next to `properties`, `associations`, `primaryDisplayProperty` and `requiredProperties`. That definition is a custom object schema, which the `hubspot` plugin in Anthropic's `claude-tag-plugins` repository shows being listed, read, created, updated and deleted under `/crm-object-schemas/v3/schemas`.

```
/crm/v3/objects/{objectTypeId}
/crm/v3/objects/p_{name}
```